Right after setup, a Claude Platform vendor may find it can't yet generate the enrollment link a customer uses to apply to Anthropic for zero data retention (ZDR), since a few minutes can pass before access arrives. Setup may also be incomplete: the organization might not be set to **Customer use**, or the Platform Zero Data Retention terms might be unaccepted. Verify both when link creation returns a `404` despite a correct user profile ID, and ask the account team if the failure persists.